A developer on a property-management platform pushes all incoming work to a batch job that runs every half hour. When landlords approve paying for their own Claude usage, the one-time code from the callback sits in that queue, and by the time the job runs it no longer works.

The authorization code in Linked billing (Claude Platform OAuth, beta) lasts only 5 minutes, so the back end should exchange it at once, inside the callback handler. The exchange goes to `auth.claude.com` with three companions: the PKCE code verifier, which is the random secret your back end created when it started this approval; the same redirect URI that the pushed authorization request carried; and a client assertion. An expired code makes the exchange return `invalid_grant`. Store the verifier tied to the browser session and the customer's record so that the handler can find it.